The Pliant connector for Claude cannot transfer money or initiate payments, according to Pliant's listing in the Claude marketplace. The same listing's tool list does include `create_transfer_draft` and `create_beneficiary`, so those two names appear alongside the stated limit. Pliant is a corporate card and spend management platform.